Five commercial real estate document types get matching show and validate tools in one Claude marketplace connector. Rent rolls have `rentroll_show` and `rentroll_validate`, T12 operating statements have `t12_show` and `t12_validate`, and offering memoranda have `om_show` and `om_validate`. Estoppel certificates have `estoppel_show` and `estoppel_validate`, while common area maintenance (CAM) reconciliations have `cam_show` and `cam_validate`. One more tool, `billing_validate`, is listed as well. This tool set belongs to CREparser Deal Review.